**Zoom Scheduler API: base URL and OpenAPI document**

The Zoom Scheduler API uses the base URL `https://api.zoom.us/v2`, according to the Scheduler reference file (`references/scheduler.md`) in the rest-api skill of the partner-built Zoom plugin for Claude. That same file names a canonical OpenAPI JSON document for the Scheduler product area, hosted on the Zoom API Hub:

```
https://developers.zoom.us/api-hub/scheduler/methods/endpoints.json
```